`client.Beta.Organization.Analytics` groups the beta organization analytics resources of the Anthropic Go SDK (anthropic-sdk-go). They include Summaries, Users, Apps.Chat.Projects, Projects, Connectors, Plugins, Skills, Artifacts, Usage, Cost, UsageReport, UserUsageReport and CostReport. Every resource named here exposes exactly one method, `List`, which issues a GET request to a path beginning with /v1/organizations/analytics/.

```go
// ctx is a context.Context; each query uses that method's own params type.
client.Beta.Organization.Analytics.Users.List(ctx, usersQuery)     // GET /v1/organizations/analytics/users
client.Beta.Organization.Analytics.CostReport.List(ctx, costQuery) // GET /v1/organizations/analytics/cost_report
```